Tomás copied his team's bulk-summarizing script into a new Workspace for a research project. The script still works in the old Workspace, but in the new one every submission is rejected with status 400. He has rewritten the JSON twice with no change.

The script creates a Message Batch (several Messages API requests sent together) with `POST /v1/messages/batches` on the Claude API. The response body holds the answer: `error.details.error_code` is `workspace_human_review_disabled`. This HTTP 400 code means the Workspace that the request belongs to has Human Review turned off, and creating a Message Batch is not available there.

The fix is to use a Workspace with Human Review on. The `requests` array, with its `custom_id` and `params` entries, is not what this error is about, so Tomás can send the same body again from such a Workspace.